More than 1000 tokens of output, mostly of no use to the main task, marks a subtask as a strong candidate for its own subagent, according to Anthropic. So does a well-defined scope with clear criteria for which information to pull out, and so does being a lookup or retrieval step whose results need filtering before they are used. Anthropic lists these as the conditions under which context isolation works best in its January 23, 2026 article "Building multi-agent systems: When and how to use them."